Mac users with computer use on may notice refused actions or slower typing in Claude Code, because version 2.1.332 (November 25, 2026) moved the macOS feature to newer safety rules. They may also find that one of their own skills or commands no longer loads, with a notice at start-up telling them to rename it. That happens when it carries the name the release reserved on such Macs, `computer-use`.